**I've written my Anthropic federation rule from what I *think* our SPIFFE tokens contain. Is there a quick sanity check?**

Yes, and it belongs before any Anthropic SDK integration. Ask SPIRE Agent for a JWT-SVID, the signed identity JWT your workload would present to the Claude API, and decode its payload:

```bash
spire-agent api fetch jwt \
  -audience https://api.anthropic.com \
  -socketPath /run/spire/sockets/agent.sock \
  -output json \
 | jq -r '.[0].svids[0].svid' \
 | jq -rR 'split(".")[1] | gsub("-";"+") | gsub("_";"/") | @base64d | fromjson'
```

Compare the printed claims with what your Workload Identity Federation rule expects. Run it as an attested workload, because an unattested host shell gets `no identity issued`. If your SPIFFE implementation isn't SPIRE, get the JWT-SVID from its own CLI or Workload API client, and decode the payload the same way.